A tattoo studio's design assistant on Claude Opus 5.5 shows Claude sketches by link. The diagnosis from the Claude API reads pattern `image_url_resigned`, kind `media_content_changed`, and the request-comparison script `prefix_diff.py` prints `content[j] (image) changed`.

This is a preserved-thinking break, meaning the conversation before a replayed thinking block no longer matches. It is reported when a URL-sourced image or document block changed, or when its bytes differ from what the first fetch returned. The usual leads are URL re-signing and re-uploads.

The check compares bytes, not the URL string, so a rotated link that serves the identical file passes. At the studio, artists re-upload retouched sketches to the same place, which changes the bytes. Sketches referenced across turns should use a `file_id` or base64 from the first request.